**Reading error rates in the Usage by product table**

The Usage by product table in the Claude directory developer portal shows a 7-day error rate for each Claude product that calls a published remote MCP server, such as claude.ai, Claude Desktop, Claude Code, and Cowork. A high rate in one product's row does not always point to the author's server. It may reflect a client-side issue on Anthropic's end instead. The table is part of the portal's beta metrics, which are computed daily and can lag by up to 24 hours.